Amazon Bedrock's `bedrock-runtime` endpoint, which serves the `InvokeModel` and `Converse` APIs, supports a core group of Claude features. These include the Messages API, prompt caching, thinking, citations and structured outputs. Tool use is supported too, and that support includes the Bash tool, the computer use tool, the memory tool and the text editor tool.